A serverless function written by Aiko answers follow-up questions, and each invocation may land on a machine that has never seen the conversation. She needs to know how the Claude Agent SDK finds the earlier turns, and what to pass when she lacks a session ID.

With a `SessionStore` attached, meaning an adapter that mirrors transcripts to shared storage, the SDK requests a transcript from the store before it spawns the Claude Code subprocess. The option decides which session it requests. `resume` asks for the session with the ID she supplies. `continue: true` in TypeScript, or `continue_conversation=True` in Python, asks for the newest session in the store.

```python
ClaudeAgentOptions(session_store=store, resume=session_id)          # this exact session
ClaudeAgentOptions(session_store=store, continue_conversation=True)  # the store's newest
```

Because her function serves many conversations from one store, Aiko saves each session ID and uses `resume`.